**Under one second for email classification**

Less than 1 second is the typical time for an AI classification quoted in the performance advice for listeners in Anthropic's email-agent demo, where a listener is a TypeScript file that reacts to email events. The figure is the claim of the demo's listener-creator skill in the claude-agent-sdk-demos repository, written there as "< 1 second typical". It applies when the listener's `context.callAgent()` call selects the model the skill recommends for speed:

```typescript
model: "haiku"
```